"AI Fluency for Scientists (beta)" is a Claude Academy course that teaches a structured way to approach scientific work with AI. It has 40 lessons and takes about 3 hours in total. Individual lessons run from 2 to 7 minutes, and most of them are hands-on exercises carried out in Claude. The course is in beta, and finishing it does not earn a completion badge.